**Q: Quick check on the anthropics/healthcare clinical-trial-protocol template: if an endpoint is left out of the alpha conserving plan, it's treated as exploratory, correct?**

Correct. The NIH/FDA clinical protocol template in the clinical-trial-protocol skill states, directly below its Section 3 table of objectives and endpoints: "Endpoints that are not listed in an alpha conserving plan will be considered exploratory." Exploratory is the third tier of that table, after Primary and Secondary, and its objectives are meant to explain or support the findings of primary analyses and to suggest further hypotheses for later research. Elsewhere in Section 3, the template says primary and secondary endpoints should be adjusted for multiplicity, meaning corrected for the testing of several endpoints.